**Q: What exactly do I send to get fast mode on Opus 4.7?**

Three things, per Anthropic's changelog entry of May 12, 2026. The API request sets two parameters:

```
model: "claude-opus-4-7"
speed: "fast"
```

It also sends this header:

```
fast-mode-2026-02-01
```

The `model` value selects Claude Opus 4.7, and `speed: "fast"` asks for fast mode, Anthropic's research preview that generates output much faster at premium pricing. The `fast-mode-2026-02-01` header goes along with those two settings. The request format is only part of what is needed: when Anthropic announced Opus 4.7 support, the entry was labeled Beta and access to fast mode was by waitlist.